An e-learning company inherits three bots through acquisitions: a grader on Claude Opus 5, a lab simulator on Claude Fable 5, and a course planner on Claude Opus 5.5. A manager asks which of them might break on Claude Fable 5.2's two Messages API rules: adaptive thinking is always on, and forced tool use isn't supported.

The starting model decides the answer.

- **Grader:** from Claude Opus 5 or an earlier Claude Opus model, both rules are breaking changes. Review its `thinking` and `tool_choice` settings.
- **Simulator:** from Claude Fable 5 or Claude Mythos 5, adaptive thinking is already always on, so only the forced tool use rule is breaking.
- **Planner:** from Claude Opus 5.5, neither rule is a change. The same holds for Claude Opus 5.6, Claude Fable 5.1, and Claude Mythos 5.1.